Five git commands are refused when Claude issues them during a watch with no message from you prompting the action: `git stash`, `git reset`, `git checkout`, `git add -A`, and `git commit -a`. Claude Code applies that refusal in watches started with `/ship` or `/steward`. It doesn't keep your unfinished edits out of the branch, since a file you're working on can still be edited and committed by Claude.